**Adding a product filter while the user scrolls**

*My UI pages through a Claude Enterprise Analytics API cost report. When someone ticks a second product, can I send `products=chat,claude_code` and continue from the current cursor?*

Two changes are needed. List parameters use bracket notation, with the parameter repeated once per value:

```
products[]=chat&products[]=claude_code
```

The cursor also has to go. On the cost and usage endpoints, a pagination cursor (the marker for the next page) is bound to the query that issued it. Passing an old cursor after changing `products[]`, `group_by[]`, `order_by`, the date range, or any filter returns a 400 error. When the checkbox changes, discard the cursor and request the first page without one, then keep every parameter fixed while you follow the new sequence.